**We compare two models in Claude Managed Agents by overriding `model` per session. The agent is configured with `max` effort, so both sides of the comparison run at `max`, right?**

Not unless you say so in each override. A per-session `model` override in Managed Agents (beta) does not inherit the agent's own `effort`. When the override has no `effort`, the session uses the default effort level of whichever model the override names. For a like-for-like comparison, write the level into every override, where it becomes that session's effort level:

```python
agent={
    "type": "agent_with_overrides",
    "id": "agent_abc123",
    "model": {"id": "claude-opus-5-5", "effort": "max"},
}
```

This Python value goes to `client.beta.sessions.create`, and the change applies to that session only.